**Roles live under `/v1/compliance/organizations/{org_uuid}/roles`, so where does the org UUID go in the Compliance API groups URL?**

It doesn't go anywhere, because the groups path has no organization UUID. Enumeration takes two steps. First list the groups:

```bash
curl --fail-with-body -sS -G \
  "https://api.anthropic.com/v1/compliance/groups" \
  -H "x-api-key: $ANTHROPIC_COMPLIANCE_ACCESS_KEY" \
  -H "anthropic-version: 2026-10-21"
```

Then take every `rbac_group_...` ID from the `data` array and request that group's members:

```bash
curl --fail-with-body -sS -G \
  "https://api.anthropic.com/v1/compliance/groups/rbac_group_01P9qRsTuVwXyZa2BcDeFgHjK/members" \
  -H "x-api-key: $ANTHROPIC_COMPLIANCE_ACCESS_KEY" \
  -H "anthropic-version: 2026-10-21"
```

Both requests send the same two headers: your Compliance Access Key in `x-api-key`, and `anthropic-version: 2026-10-21`. The first call needs the `read:compliance_org_data` scope and the second needs `read:compliance_user_data`, so the key should carry both.